**Q: Exporting from Zoom Docs over the API: which endpoints?**

The Export tag of the Zoom Docs API has two operations, as recorded in the Zoom plugin's endpoint reference in Anthropic's knowledge-work-plugins repository. One creates the export and the other reports on it. Send a POST to `/docs/exports` to create a file export; its operation ID is `Createafileexport`. To get the status of an export, send a GET to `/docs/exports/{exportId}/status`, whose operation ID is `Getfileexportstatus`.

```
POST /docs/exports                     Createafileexport
GET  /docs/exports/{exportId}/status   Getfileexportstatus
```

The status path is keyed by `{exportId}`, not by a file ID.